**I'm about to ask Claude Code's `/claude-api` skill to add OpenTelemetry to my project. Did anything change there recently?**

Claude Code 2.1.309 made two OpenTelemetry updates to the `/claude-api` skill. When asked to add OpenTelemetry, the skill offers API tracing alongside SDK tracing. It was also updated to reflect that service account keys and Workload Identity Federation tokens can now manage OpenTelemetry destinations.

A third improvement in 2.1.309 applies more broadly: the skill checks the live docs before it says that a feature is unsupported.